**My mental model is that Claude Tag denies everything by default, so with no entry Claude can't reach the host. Is deleting an entry the safe way to lock things down?**

That model is wrong, and deleting can have the opposite effect. After a domain entry is removed through the Claude Tag API (beta, Claude Enterprise only), the remaining entries, the credentials, and the environment decide access to its hosts. The environment is the sandbox that Claude works in, and it has its own network access setting. It might allow requests that the entry stopped. This applies to both kinds of entry. A block refuses matching requests, and an allow entry limited to some methods or paths causes unmatched requests to its host to be refused. Check what the environment permits first.